Service-credential endpoints joined the Claude Tag API on December 22, 2026. They let code manage the service credentials that belong to a Claude Tag Bundle. At that date the endpoints were in beta and offered to Claude Enterprise organizations, and every call to them needed the beta header `experimental-claude-tag-2026-10-21`. No new kind of key was introduced: an Enterprise Admin API key that already held the `write:claude_tag` scope was allowed to change a bundle's credentials.